**New to Claude Code cloud environments: what is a setup script, and do I need sudo in it?**

A setup script is a Bash script that runs when a new cloud session starts, before Claude Code launches. Use it to install dependencies, configure tools, or fetch anything else the session needs that isn't pre-installed on the VM.

You don't need `sudo`, because the script already runs as root. The operating system is Ubuntu 24.04, so `apt install` works, and so do most language package managers. If your project depends on a system package or toolchain that cloud sessions lack, the setup script is the place to install it so that it's ready when Claude begins working.